Claude Platform's Migration Guide, found at `https://platform.claude.com/docs/en/about-claude/models/migration-guide.md`, lists migration guides organized by model. Its use is as a first step: a reader looks through the list, identifies the guide for the target model (the model that the application is moving to), and fetches that guide next. The choice follows the destination of the migration.